A design that gives each of 1,500 projects its own recurring agent schedule would exceed the standard allowance on Claude Platform. The Claude Managed Agents beta permits 1000 such cron-driven configurations for one organization, and the route to more is to contact Anthropic support. These configurations, which start a new session at every firing, are called scheduled deployments.